An idempotency key is required by the first event processing rule in "Meeting + Webhooks + OAuth Refresh Orchestration", a reference in the `general` skill of the partner-built Zoom plugin for Claude in the GitHub repository anthropics/knowledge-work-plugins. The rule says to apply the key so that processing Zoom webhook events does not produce duplicate state updates. In the guide's minimal flow, the key is persisted together with the meeting right after the app calls `POST /v2/users/{userId}/meetings`, and a component called `ProjectionWorker` later applies queued webhook events to meeting state.